Planning next quarter's roadmap, the lead engineer of a fleet-maintenance startup has to record two things about approval rules for agent tool calls: whether the capability is generally available, and where it can be deployed.

The capability is permission policies in Claude Managed Agents, which control which agent toolset, MCP, and custom tool calls can run. It is in beta, under the beta header `managed-agents-2026-04-01`. Four platforms offer it, all in beta: the Claude API, Claude Platform on AWS, Claude Models on Google Cloud (Anthropic managed), and Amazon Bedrock.

Amazon Bedrock deserves a note in the roadmap, because some behavior differs there. For example, an agent toolset or MCP toolset sent with no policy gets `auto` (the server allows, denies, or asks), or `always_ask` (each call waits for approval) where `auto` isn't available.